**Dynamic workflows** is a toggle in Claude Code's `/config` menu that controls the `enableWorkflows` setting. Changing it writes `enableWorkflows` to your user settings in `~/.claude/settings.json`, and toggling back to your plan's default removes the key again. Claude Code hides the row while a settings source other than your user settings either sets `enableWorkflows` or sets `disableWorkflows` to `true`.